The contracts manager at a home nursing coordination service wants her own copy of the confirmation when an engineer accepts Anthropic's healthcare agreement. The engineer's idea is to forward a screenshot.

Claude Models on Google Cloud (Anthropic managed) has a better route. On acceptance of the Business Associate Agreement (BAA) for HIPAA readiness, Anthropic emails a record to the address entered during account setup. Before accepting, the engineer can enter one more address, provided it is in the same domain as the setup address. That option is unavailable if the setup address uses a public email provider.

There is an exception to plan for. If any workspace has a customer-managed encryption key, Anthropic might not email the record. In that case, the engineer downloads the BAA from the **HIPAA compliance** card in the Claude Console after accepting. Enabling HIPAA readiness is permanent.